Who controls the message history matters when adopting Claude Opus 5.6. If the Claude Agent SDK or a similar product manages it, verify whether the prefix check, the API's test for changes ahead of a returned thinking block, has any effect on that setup. Messages API code that builds its own history must leave past turns untouched, including at the moment a conversation changes models. Claude Sonnet 5.6 has this requirement too, which is described as keeping conversations append-only.